The preserved-thinking prefix check on the Claude API can fail after certain edits in a conversation that uses async tools (slow calls first answered with `status: "running"`). Examples include adding the wait tool entry or editing it, and editing a result that comes before a response with a thinking block. After a compaction summary, dropping or editing a call that was still running at that point can also fail it, as can dropping or editing that call's latest result before it. The outcome of a failure depends on the model.